An economics lecturer, Dr. Haruka Imai, planned a seminar in which thirty students would question Claude about real blockchain activity. Her worry was setup: she did not want to spend the first hour helping everyone register with a data provider and paste in credentials.

The Etherscan connector for Claude removes that step, according to its listing in the Claude marketplace, which states: "No API key or account is required." An API key is a credential that a service issues to identify whoever is calling it. The connector gives Claude read-only access to public onchain data through the Etherscan API V2 across 60+ EVM chains. Each student can add it with the listing's "Add to Claude" button and start asking about wallets, transactions or gas prices without obtaining a key or opening an account for it.